Before handing a new research agent to her lab group, Dr. Okafor asks a simple question: if she configures nothing about approvals, will the agent stop and check with someone before using its tools?

For a Claude Managed Agents agent defined with the Anthropic Terraform provider's `anthropic_beta_agent` resource, the answer lies in `tools.agent_toolset_20260401.default_config.permission_policy`. This is the default permission policy for tools, controlling whether tool calls are auto-approved or require confirmation, and it defaults to `always_allow`. A bare toolset entry such as `tools = [{ agent_toolset_20260401 = {} }]` therefore gets `always_allow`.

The other two options are `always_ask` and `auto`. Dr. Okafor picks a different default by naming it explicitly:

```terraform
tools = [{
  agent_toolset_20260401 = {
    default_config = {
      permission_policy = { always_ask = {} }
    }
  }
}]
```